**Setup errors in Claude Tag troubleshooting**

Setup errors is the part of the Claude Tag troubleshooting page that deals with failures during admin setup. Claude Tag is Claude working in a team's Slack channels, available on Team and Enterprise plans. While an Owner runs setup at `claude.ai/admin-settings/claude-tag`, the page can display a message in place of the next step. Setup errors lists every one of those messages and pairs each with its fix, so the Owner can look up the wording on screen and apply the matching remedy.